Luis, a graduate student in ecology, has a folder of bird-count CSV files on his laptop. He plans to paste the folder's path into his Messages API prompt and ask Claude to write Python that averages the counts.

The path alone will not get Claude's code to the data. With the code execution tool, Claude's Python runs in a container on Anthropic's side, not on Luis's laptop. Files that are still on his machine are not in that container, so they must be put there before Claude's code can open them.

Luis does this by uploading each CSV with the Files API, which gives back a file ID. He then places that ID in a `container_upload` block in his message. The files are loaded onto the container, and from that point the code Claude writes can open them.